After each deploy, a language-practice app loses its learners' conversations. The developer removed the app's chat table on adopting the SDK thread helper, reasoning that the helper and the server together remembered everything.

Neither is lasting storage. The helper for message threads, a beta feature of the Claude Messages API, keeps the conversation only in memory, so the history ends with the process. The server copy is best-effort: a thread expires 5 minutes after its last request, and no API exists to list or read one.

Any conversation that must outlive the process needs the application's own copy. The practice app should save each learner message and each Claude reply in its own storage. After a restart, it can send that full conversation in a new create request (`"thread": {"type": "create"}`, with `system`, `tools` and the header `message-threads-2026-08-12`) and continue from the new response `id`.